**Reviewer's Checklist for a Draft from the clinical-trial-protocol Skill**

These checks test whether a preliminary protocol follows the Step 2 instructions of the clinical-trial-protocol skill in Anthropic's anthropics/healthcare repository.

**Objectives and Endpoints (about 50 lines)**
- The content is a table whose columns are Objective, Endpoint and Justification.
- There is 1 primary row, 2-4 secondary rows and, where applicable, 1-3 exploratory rows.
- Every secondary endpoint, whether safety, an additional efficacy measure, quality of life or a biomarker, carries its timing and a justification.
- Items such as correlative studies, sub-group analyses or mechanistic biomarkers that are exploratory are marked that way, as hypothesis-generating and not powered.
- The entries match exactly those in the Synopsis table and in the Statistical Analysis section, which arrives in Step 4.

**Justification for Dose (4.3)**
- A drug protocol explains how the dose was selected, drawing on the Phase 1 maximum tolerated dose or recommended Phase 2 dose (MTD/RP2D), Phase 2 dose-finding and pharmacokinetic/pharmacodynamic (PK/PD) modeling.
- It uses preclinical evidence, including animal studies and the human equivalent dose (HED) calculation, as well as prior clinical data.
- It gives reasons for route and frequency and cites specific studies or data.
- A device protocol instead reports specifications and settings, procedure details like surgical technique or implantation approach, and why the procedure is timed or repeated as it is.

**End of Study Definition (4.4)**
- An individual participant is complete after the final visit or procedure in the Schedule of Activities (SoA), counting final follow-up.
- The study's overall end is tied to the last participant's last visit, database lock or a stated date.
- Grounds for ending early are given, among them safety concerns, futility, external data and decisions by a regulator or the sponsor.